A ticketing platform launches a flash sale, and its Claude-powered help widget jumps from a trickle of requests to a flood within minutes. The logs fill with 429 responses. The developer is puzzled, because her error handling was written to expect 529 during sudden surges.

The behavior changed on August 11, 2025. Since then, some customers might see 429 (`rate_limit_error`) errors after a sharp increase in Claude API usage, caused by acceleration limits on the API. Similar scenarios previously produced 529 (`overloaded_error`) errors. Her handler matches the old pattern, so it misses these failures. She should update it so that the code dealing with traffic spikes recognizes status 429 with the type `rate_limit_error`, and read those errors as a possible result of how abruptly usage rose.